An analyst mapping company histories cares whether one firm bought another or sued it. He finds that his scoring script treats both as equally right as long as the two firm names match, and he wants a check that reads the words on the link too.

The knowledge graph evaluation in Anthropic's claude-cookbooks repository works the way he observed. A relation is a true positive when both canonicalized endpoints match a gold (source, target) pair, and the predicate, the wording that names the relationship, is ignored.

The evaluation's README says that stricter scoring would require adding a predicate-similarity check. Its example is a Claude judge call per candidate pair, meaning one call to Claude for each pair under comparison. The README describes this as something a user would add, so the analyst has to build that step himself on top of `eval_extraction.py`.